**Q: Couldn't clients resume MCP sessions already? I thought that was what the session header was for.**

Resuming session-based state was possible, but it depended on work that clients rarely did. The client had to persist the `Mcp-Session-Id` value and resend it out of band, that is, separately from the conversation itself. SEP-2567 (created 2026-03-11), the Model Context Protocol proposal that removes sessions and that header, notes that almost no clients do this. Explicit state handles work differently. They are identifiers returned in tool results, so they sit in the chat transcript, and a client that persists chats also persists the handles automatically. SEP-2567 describes resumption through handles as consistent across clients.